`https://api.anthropic.com/v1/messages` is the Claude API URL for message requests, and a basic cURL call to it sets three headers with the `-H` flag. `Content-Type: application/json` marks the body as JSON, `x-api-key` authenticates with the key stored in `ANTHROPIC_API_KEY`, and `anthropic-version: 2026-10-21` gives the API version. Beta features and keys scoped to the whole organization each call for a further header.

```bash
curl https://api.anthropic.com/v1/messages \
  -H "Content-Type: application/json" \
  -H "x-api-key: $ANTHROPIC_API_KEY" \
  -H "anthropic-version: 2026-10-21" \
  -d '{
    "model": "claude-opus-5-6",
    "max_tokens": 16000,
    "messages": [
      {"role": "user", "content": "What is the capital of France?"}
    ]
  }'
```